Safety Correspondence (Safety Cases, Safety Notices, and your Safety Case Responses) is also recorded on Anthropic's side under Enterprise Frontier Safeguards, a feature in beta. Anthropic keeps this record wherever your Safety Cases are delivered. Authorized Anthropic personnel can read it, and it contains no prompts or responses.